**Q: I'm an experienced engineer planning an in-house system for evaluating our Claude prompts. The loop looks trivial. Is there a catch?**

The complexity lies in implementing effective graders. A grader is the component that scores the quality of each response from Claude, typically from 1 to 10, and those scores are averaged to measure a prompt's performance. Even with that complexity, the five-step workflow taught in the Claude Academy course "Claude with Google Cloud's Vertex AI" provides a solid foundation for building your own evaluation system: draft a prompt, create an evaluation dataset of sample inputs, feed the prompts through Claude, feed the responses through a grader, then change the prompt and repeat.